"It said something about a comment and wouldn't save," a colleague tells the IT lead at a veterinary-scheduling company, who can't advise from that alone.

Two refusal messages on the Security posture page in claude.ai concern the comment on an attestation, the value that a member saves on a control, and they look alike:

- "This control's attestation has a comment that this page no longer shows for your organization"
- "This attestation may have a comment that couldn't be loaded."

The text on screen can differ from these quotations in wording or language, so the lead asks what it said and when it appeared. The first shows only after clicking **Attest** in the dialog box. The second shows on the attestation and in the dialog box, where **Attest** cannot be clicked. The colleague may also have met neither, since the page can refuse saves for other causes with other messages.